**Q: I thought setting `otlpContentCapture` would stop Claude Desktop on 3P from writing prompts to `audit.jsonl`. Why is the text still there?**

That key doesn't affect the file. In Claude Desktop on third-party (3P), no configuration key, `otlpContentCapture` included, turns off the `audit.jsonl` session audit log or changes what it records. The app writes the file for sessions in the Claude tab that run on the device, with the full text of prompts, responses, and tool inputs and results.

The app doesn't send `audit.jsonl` off the device. It also doesn't encrypt the file, so protection at rest depends on the device's full-disk encryption, such as FileVault or BitLocker.